**What a Slack channel needs before Claude can report on deals**

Before a sales team can ask `@Claude` about a renewal, a stalled deal or the pipeline, the Slack channel must have a way to reach the account records (customers) and deal records (tracked sales prospects). In Claude Tag, those records come through a Go-to-market connection such as Salesforce, HubSpot or Gong, so that connection is mandatory for pulling deal and account state. Asking `@Claude what can you access from this channel?` shows whether one is in place.